**Q: My Claude Code terminal sessions on Microsoft Foundry open in auto mode. I'd rather start in something else. Where do I change that?**

Set `permissions.defaultMode` to the permission mode you want sessions to start in. A permission mode decides which actions Claude can take without asking you first, and Manual mode, which asks before most edits, shell commands and network access, has the config value `default`. If you work in the VS Code extension, you can pick a mode from the extension's mode indicator.

Both options cover interactive terminal and VS Code sessions on Amazon Bedrock, Google Cloud's Agent Platform, Microsoft Foundry, and signed-in Claude apps gateway sessions, where auto mode (a classifier reviews actions instead of you) is available by default.